`^[0-9a-f]{20}$` is the pattern for `RoleDigest`, the Enterprise Frontier Safeguards (EFS) CloudFormation parameter that makes a stack's role names its own. The value is the first 20 characters of a SHA-256 hash, produced in bash or zsh:

```
printf %s 'anthropic-efs:<OrganizationId>:<UserProfileId>/<BucketName>' |
  sha256sum | cut -c1-20
```

This command is mandatory whenever the stack has a `UserProfileId`. On a Mac that lacks `sha256sum`, `shasum -a 256` takes its place. Matching the pattern is not enough, since Anthropic cannot find the roles under any other value. With no `UserProfileId`, drop it and the colon before it, or use the Claude Console's value.